**Design note: choosing a naming style for a set of MCP tools**

*Question.* A team is naming a group of Model Context Protocol (MCP) tools and wants related tools to read as a family. Does the protocol force one style?

*Basis.* This note uses SEP-986, the tool name format proposal created on 2025-07-16 (Final status). It is kept as a historical record, so the current MCP specification and its changelog take precedence where the protocol has since changed.

*Options.* SEP-986 imposes no single convention, and its four valid examples each use a different style:

| Example | Style |
| - | - |
| `getUser` | mixed case, no separator |
| `user-profile/update` | dashes, with a slash for hierarchy |
| `DATA_EXPORT_v2` | uppercase with underscores |
| `admin.tools.list` | dotted namespace |

The breadth was deliberate. Lower-kebab-case (lowercase words joined by dashes) is common, yet many tools and clients rely on capitals, underscores, dots and slashes for namespacing or clarity. The permitted characters drew on patterns in major clients, including VS Code and Claude, and match ordinary programming and API conventions. Allowing hierarchical names with `/` and `.` was a stated goal, as were predictability and interoperability across clients, support for human-readable and machine-generated names alike, and the avoidance of restrictions that would block valid uses.

*Decision.* The team adopts dotted names modeled on `admin.tools.list`.

*Constraints to record.* Each tool name SHOULD be unique within its namespace, so no two tools there share a name. Casing is significant because tool names are case-sensitive: `admin.tools.list` and `Admin.tools.list` are not the same name.